Fatima administers a proxy that sits between company apps and several MCP servers. She notices a header called `Mcp-Param-Region` in the traffic, and her habit is to strip any header that her configuration doesn't know.

That habit breaks the Model Context Protocol (MCP) Streamable HTTP transport, version 2026-07-28. An `Mcp-Param-{Name}` header carries a copy of a tool parameter that the server marked with `x-mcp-header`. An intermediate server that does not recognize such a header MUST forward it and otherwise ignore it, as the HTTP Semantics RFC (RFC 9110) requires. Fatima sets the proxy to pass these headers along.

A different duty applies when the header is recognized. Servers MUST reject a request whose recognized `Mcp-Param-{Name}` header contains invalid characters. Valid header values consist of visible ASCII, space and horizontal tab, and unsafe values arrive Base64-encoded as `=?base64?{Base64EncodedValue}?=`.